**We're on the Team plan with three Slack workspaces connected. Do I have to turn Claude Tag on in each one separately?**

Normally not. The Team plan has one switch, **Respond in channels**, that turns Claude on or off in the channels of every connected workspace. Find it at **Claude's access > Channels > Slack**, at the top of the **General** tab.

There is an exception to know about: the switch doesn't override a workspace that was turned off on its own, so that workspace stays off even with **Respond in channels** on. And if your organization's Slack configuration can't be expressed as one on-or-off choice, the page shows **Respond in all channels** in its place, along with separate controls on each workspace and channel page.